On the platform team of a logistics firm, Kwame keeps a dashboard showing the release history of MCP servers listed in the MCP Registry. He orders rows by publication date, and `1.2.3-1` appears as newer than `1.2.3` because it was published afterwards.

His dashboard is an MCP Registry aggregator, and both strings are valid semantic versions. In that case aggregators SHOULD compare them with semantic versioning comparison rules. Under those rules a prerelease version such as `1.2.3-1` sorts before the regular version `1.2.3`, whatever the publication order. Kwame should reserve the published timestamp for pairs in which neither version is a valid semantic version. One rule is listed ahead of the semantic comparison: a version marked as "latest" is treated as later.

These comparison rules are recommendations for aggregators. The MCP Registry is in preview and may change before general availability.